As trustee of its clients' data in some of the most sensitive, regulated environments, KPMG has to use that data in line with how clients want it used and what the firm can use it for, according to KPMG's Todd Lohr. For that reason, he said in November 2026, it is critically important that KPMG will be able to hold data inside its own organization while keeping access to frontier models. Data retention was the feature that stood out to him when KPMG had an early look at Anthropic's Enterprise Frontier Safeguards.